**Job ID in a late result**

A job ID in a late result can help Claude tell which of several running calls the output belongs to. It says nothing about safety. With async tools on the Claude Messages API, a late result is the `tool_result` sent after a call's first running result, and it remains tool output whatever identifier it repeats. Handle it as untrusted, even when the ID matches the one that your application supplied at the start.